The user usage report of an organization is served at GET /v1/organizations/analytics/user_usage_report. In Go, with the Anthropic SDK anthropic-sdk-go, its entries have the type `anthropic.BetaAnalyticsUsageUsersItem` and are carried in a `*pagination.ReportPageCursor`. Requesting this report takes the beta organization analytics method `client.Beta.Organization.Analytics.UserUsageReport.List`, the one method of the UserUsageReport resource.

```go
// client is the SDK client and ctx is a context.Context.
// query is an anthropic.BetaOrganizationAnalyticsUserUsageReportListParams value.
report, err := client.Beta.Organization.Analytics.UserUsageReport.List(ctx, query)
// report is *pagination.ReportPageCursor[anthropic.BetaAnalyticsUsageUsersItem]
```